**Q: My understanding is that after running `flatten_asm` from the instrument-data-to-allotrope skill, the analyst, timestamp and instrument details are repeated on every measurement row, not stored once. Is that how it works?**

That is how it works. In the flattening guide of this skill, part of the bio-research plugin in anthropics/knowledge-work-plugins, `flatten_asm` loops over the technique documents in the ASM JSON and reads each one's `measurement-aggregate-document`. It maps `analyst` to `analyst` and `measurement-time` to `measurement_datetime`, then merges both with `device_info`, the dict holding `instrument_serial_number` and `instrument_model`:

```python
meas_agg = doc.get("measurement-aggregate-document", {})

common = {
    "analyst": meas_agg.get("analyst"),
    "measurement_datetime": meas_agg.get("measurement-time"),
    **device_info
}

for meas in meas_agg.get("measurement-document", []):
    row = {**common}
```

Every row created from the `measurement-document` list starts as a copy of `common`. Because `common` is rebuilt for each technique document, rows carry the analyst and time of their own document.